**How do I turn on incremental text for a Managed Agents session? I expected a setting on the session and can't find one.**

The opt-in belongs to the stream connection, not the session. In Claude Managed Agents the feature is called live previews, and you request it by adding the `event_deltas[]` query parameter each time you open a stream. Repeat the parameter once for every event type you want previewed:

```
GET /v1/sessions/{id}/events/stream?event_deltas[]=agent.message&event_deltas[]=agent.thinking
```

Only two values are accepted: `agent.message` and `agent.thinking`. Any other value, such as `agent.tool_use`, returns a 400. A request carrying more than 100 values also returns a 400. Because the choice is per connection, a second connection to the same session gets previews only if it passes the parameter too.